**Q: How do I stop a backup model from writing a long, expensive reply when Claude's server-side fallback kicks in?**

Put a limit on that model's entry in the `fallbacks` field. Server-side fallback, the Claude API beta that retries a refused request on another model, gives you two settings for this on an entry: `max_tokens` and `output_config.effort`. Setting either one limits what the fallback model writes.

Each attempt is billed at the prices of the model that ran it, so restricting the fallback model's output caps what that attempt costs. Afterward, you can check the result in `usage.iterations`, the per-attempt usage record, by reading `output_tokens` on the `fallback_message` entry.